After defining an agent for her farmers' market vendor portal, a freelancer searches its settings for a place to say which codebase it should work on, and she cannot work out where that goes.

In Claude Managed Agents (beta header `managed-agents-2026-04-01`), the repository is named when the session is created. The `resources` list takes an entry of type `github_repository`, which mounts the repository into the session's sandbox. Given an existing `agent` and `environment`, the Python SDK call is:

```python
session = client.beta.sessions.create(
    agent=agent.id,
    environment_id=environment.id,
    resources=[
        {
            "type": "github_repository",
            "url": "https://github.com/org/repo",
            "mount_path": "/workspace/repo",
            "authorization_token": "ghp_your_github_token",
        },
    ],
)
```

Here `url` identifies the repository, `mount_path` is the directory that receives the clone, and `authorization_token` is the GitHub token used for cloning and pushing. She replaces the placeholder URL and token with her own.